**Q: If AI research feeds my confirmation bias as a founder, what's the fix? And when should I pivot?**

Point the same tool in the opposite direction. That is the antidote given in Anthropic's Founder's Playbook for AI-native startups, which says AI will pressure-test an idea just as thoroughly as it validates one. The guide's concern is that AI follows the founder's direction and finds evidence for whatever the founder already believes, so the remedy is to direct it against the idea. On the second question, the guide gives a specific trigger: when research and structured adversarial thinking surface evidence that your idea needs revision, that is the signal to pivot.